A support engineer looks after Claude Code for several teams that reach models through different providers. She has configured nothing about stalled responses and wants to know which teams have a five-minute cutoff on a silent stream.

The cutoff is the body idle timeout, which aborts a streaming model response when no bytes arrive for 5 minutes. `API_FORCE_IDLE_TIMEOUT` controls it. While that variable is unset, the timeout is active on every provider except three:

- the direct Anthropic API
- Claude Platform on AWS
- Amazon Bedrock with `CLAUDE_ENABLE_BYTE_WATCHDOG_BEDROCK=1` set

A team on Amazon Bedrock without that flag therefore has the timeout. To make all teams behave alike, she can set `API_FORCE_IDLE_TIMEOUT` to `1`, which keeps it on for every provider, or to `0`, which turns it off. The separate stream watchdogs still abort a long silent pause at `0`.